**The `page` parameter and `next_page` cursor of List Federation Issuers**

`page` is an optional string query parameter of the Claude API's beta List Federation Issuers endpoint, `GET /v1/organizations/federation_issuers`. It takes the opaque cursor that a previous response returned in its `next_page` field, and the endpoint then returns the following page of issuers:

```
GET /v1/organizations/federation_issuers?page=<next_page value>
```

A `next_page` of null means that there are no more results to fetch.